The competitive-brief skill in Anthropic's product-management plugin advises basing feature ratings on real product experience, customer feedback and reviews, not just on marketing claims. Because features exist on a spectrum, it considers "Has feature X" less useful than "How well does it do X?" The skill also says to weight a comparison by what matters to target customers rather than by total feature count, and to include the "why it matters" for each capability area, since not all features matter equally to buyers.